**PR Steward pushes fixes to our pull requests. Is there a way to avoid paying for Claude Code Review on those pushes?**

Yes. Where PR Steward pushes fixes, your organization can skip Code Review on the pushes that PR Steward makes, and so pay for fewer reviews.

This matters because total Claude Code Review spend depends partly on how many reviews run. In a repository whose **Review runs** setting is **After every push**, each push triggers a review and cost multiplies with the push count. The same per-push cost accrues on a pull request that someone subscribed with `@claude review always` in the other two modes. Leaving PR Steward's pushes out lowers the number of reviews you're billed for.